**Q: I'm new to the Python Agent SDK. A background task finished and I got a `TaskNotificationMessage`. What's in it, and where is the task's output?**

The output location is in `output_file`, a string holding the path to the task's output file. For a shorter account, `summary` holds a summary of the task result.

The outcome is in `status`, typed `TaskNotificationStatus`, which is `"completed"`, `"failed"`, or `"stopped"`. Three identifiers come with every notification: `task_id`, `uuid`, and `session_id`. The remaining two fields are optional and default to `None`: `tool_use_id`, the associated tool use ID, and `usage`, a `TaskUsage` with token and timing data.

```python
if isinstance(message, TaskNotificationMessage):
    if message.status == "failed":
        print(message.summary)
        print("details in", message.output_file)
```